A startup's sales assistant has about a dozen tools today, and next quarter the team plans to connect several MCP servers. The lead developer wonders whether hiding unused tools until they are needed is worth doing now or later.

The relevant feature is the Claude API's tool search tool, which keeps tools marked `defer_loading: True` out of the prefix until Claude loads them by name. Its payoff depends on schema size. In the Claude Cookbook's cost optimization guide (August 9, 2026), an insurance claims agent with about a dozen tools saved only 429 tokens, going from 2,125 to 1,696. Once tool schemas run past about 10K tokens, which MCP servers reach quickly, tool search often pays for itself.

For this team the gain is modest today and likely larger after the MCP servers arrive. Their own eval should confirm it.